A podcast-hosting startup's Java backend starts a Claude Managed Agents session, sends one message and never reads anything back. The developer then notices that a tool call seems to be waiting for something. The agent's toolset was created with this setting:

```java
.permissionPolicy(BetaManagedAgentsAutoPolicy.builder().build())
```

That is the `auto` permission policy, available in Java SDK 2.63.0 and later through `client.beta()`. Under it, a tool call can pause for your approval. The place to respond is the application's event loop, the code that streams the session's events over SSE, so the backend needs such a loop that answers paused calls. Open the stream before sending the message, since it only delivers events that occur after it opens. If nobody is watching the run, the loop answers `deny`.